# Two statuses, two owners: `account_status` and `enforcement_status` compared

A Claude Platform user profile, the object you create for each end customer, can hold two fields that sound alike and answer different questions.

| | `external_user_details.account_status` | `enforcement_status` |
|---|---|---|
| Records | Your own decision about the account | A summary of Anthropic's open enforcement actions |
| Set by | You | Anthropic |
| In an update request | Replaces the stored value | Causes a `400` |

The same `400` is returned for `enforcement_actions`, the list of open actions, and the rule covers create requests as well as updates.

## Your side

Suppose you suspend a customer. In the Python SDK, one call records that decision, and in this example it also deletes a `trial_cohort` metadata key by sending an empty string:

```python
client = anthropic.Anthropic()

profile = client.user_profiles.update(
    profile_id,
    external_user_details={"account_status": "suspended"},
    metadata={"trial_cohort": ""},
)
```

## Anthropic's side

An enforcement action is a restriction or a ban that Anthropic puts on the profile. During the time it is open, inference requests carrying that profile's ID can be refused, either some of them or all. The effect stays with that end customer, and your other customers' requests aren't touched.

`enforcement_status` isn't a full explanation of refusals, however. A profile can read `unrestricted` and still have a request refused, for a reason that neither enforcement field shows. When that happens and you want to ask Anthropic about it, send two identifiers: the refused request's request ID and the ID of the user profile.